After three acquisitions, a hotel group's housekeeping software is split across a Python scheduler, a TypeScript dashboard, a Ruby staff portal and a PHP guest-request form. One engineer has to get all four ready to hand chores to an autonomous assistant, and he would rather not write HTTP wrappers for each.

Each language has an Anthropic SDK for working with Claude Managed Agents, the beta feature that runs an agent in a sandbox and streams its events back. One command installs each SDK:

```bash
# Python
pip install anthropic

# TypeScript
npm install @anthropic-ai/sdk

# Ruby
bundle add anthropic

# PHP
composer require "anthropic-ai/sdk" "guzzlehttp/guzzle:^7"
```

The names differ in ways that are easy to mix up. Python and Ruby both use `anthropic`, npm uses the scoped name `@anthropic-ai/sdk`, and Composer uses `anthropic-ai/sdk` with no `@`. The PHP command names two packages, so Guzzle 7 is added together with the SDK.